`ApiError` is a custom error class in the example server of the mcp-builder skill's guide to MCP (Model Context Protocol) TypeScript SDK v2, in Anthropic's anthropics/skills repository. It extends `Error`, stores the HTTP status as a read-only property, and takes its message from `httpErrorMessage`, the helper that words each status as recovery advice. The server throws it whenever `response.ok` is false. Because the status is kept, callers can tell a 404 from other failures.

```typescript
class ApiError extends Error {
  constructor(readonly status: number) {
    super(httpErrorMessage(status));
  }
}
```